Two takeovers in Kwame's sample involved very similar companies, yet one closed at a much richer price, and his reviewer wants to know what could explain it. The valuation-methodologies reference of the initiating-coverage skill, which belongs to the equity-research plugin in Anthropic's anthropics/financial-services repository, lists five factors to consider when adjusting precedent transaction multiples, the valuation ratios drawn from past M&A deals.

Market conditions cover bull versus bear markets and M&A activity levels. Deal structure distinguishes a strategic buyer from a financial buyer. Synergies matter because transactions with high synergies command premiums. Competitive dynamics asks whether there was a single bidder or multiple bidders. Time value reflects that older transactions are less relevant. Kwame can go through both deals factor by factor and decide whether either multiple needs adjusting before it informs his valuation.